Short server names that use only ASCII letters, digits, hyphens, and underscores are safe to keep when an MCP connector integration moves to Claude Opus 5.6. A server called `example-mcp` needs no edit, for instance. Other names are not guaranteed to pass, because this model turns some of them away with a 400 error. A host-and-port style name shows the problem: the colon-bearing `localhost:8080` is one that Claude Opus 5.6 does not accept.